`inflight: set[asyncio.Task[None]]` tracks the running work tasks in the example Python webhook handler for self-hosted Claude Managed Agents workers (beta). Each task joins the set when created and leaves through a done callback on completion. The `shutdown()` coroutine cancels whatever remains and waits for those tasks, which lets a running item upload changed memory files and remove its store directories before the process exits.

```python
inflight: set[asyncio.Task[None]] = set()

async def shutdown() -> None:
    for task in inflight:
        task.cancel()
    await asyncio.gather(*inflight, return_exceptions=True)

# in the request handler:
task = asyncio.create_task(run_queued_work())
inflight.add(task)
task.add_done_callback(inflight.discard)
```